Segmentation discovery is a pattern discovery technique in the `/explore-data` skill, which belongs to the data analyst plugin in Anthropic's knowledge-work-plugins repository. It identifies natural segments in a dataset through four activities: finding categorical columns with 3-20 distinct values, comparing metric distributions across those segment values, looking for segments whose behavior is significantly different, and testing whether each segment is homogeneous or contains sub-segments.